The admin panel of a subtitle-generation service fetches every worker in a long session and then throws most rows away in the browser, keeping just those that are active or waiting.

Claude Managed Agents (beta, header `managed-agents-2026-04-01`) can apply that filter in the request. When listing a session's threads, the places where individual agents work, add the `statuses[]` query parameter. One occurrence selects one status, and repeating the parameter selects several. For active and waiting threads together, the query string is:

```
?statuses[]=running&statuses[]=idle
```

A view of only the busy agents would use `?statuses[]=running`. When `statuses[]` is left out, the request returns threads of every status, which explains why the panel has been receiving rows that it doesn't need.